Two weeks into raising money for his robotics startup, Kwame has a long list of investors and no clear sense of who has shown real interest in his slides or what to write to each of them next.

Fundraising is a workflow named in the Claude marketplace listing for the DocSend connector, which connects Dropbox DocSend to Claude. The listing describes four activities: sharing pitch decks and fundraising materials, tracking investor engagement, identifying interested investors, and preparing personalized follow-ups.

These match Kwame's problem in order. In natural language, he can have Claude share the deck through DocSend and track how investors engage with it. He can then ask which investors appear interested and have Claude help prepare a personalized follow-up for each one. Claude works with his authorized DocSend content, links, and engagement data while respecting his existing access controls.